In the Excel Demo, Anthropic's Electron desktop sample for the Claude Agent SDK, Claude creates complex spreadsheets based on the requirements that the user gives. The demo works with Excel formulas, calculations and automatic recalculation. It can build multi-sheet workbooks, meaning workbooks that hold several related sheets, and it applies styling such as headers, colors, borders and formatting. These features belong to a demo intended for local development only, not for production or use at scale.